Linked billing connections (beta), each tying a customer's Claude organization to a user profile in the developer's organization, usually end in one of three ways. An Admin of the developer's organization can unlink the customer in the Claude Console. The developer's back end can end the connection through the API. The customer can unlink the app. Anthropic sends the developer no notice of that last case, so the developer should check whether customers are still linked. Less common endings exist as well.